**Rewriting the system prompt on every turn**

*We rebuild our system prompt each turn with fresh context and resend the history, thinking blocks included. It works on Claude Opus 5.5. Safe on Claude Opus 5.6?*

Expect failures. When a thinking block comes back to the Messages API, the API verifies that the system prompt, tools, and messages preceding that block are the same as before. A rebuilt system prompt fails that check, and on Claude Opus 5.6 the default result is a 400 error saying the block is "bound to a different conversation". Claude Opus 5.5 might accept the identical request, so its success tells you little.

Keep everything ahead of a thinking block unchanged, and send empty thinking blocks too, since omitting one can also fail the check.